**Pressing a Claude Code mod's button with a single key**

A mod author who wants users to trigger a button without tabbing to it picks a single lowercase letter or a single digit and passes it to the `Button` element as the `hotkey` prop, for example `hotkey: 'a'`. In the mod's JavaScript, with a callback `showFirstTab` defined by the mod:

```javascript
Button({ label: 'One', hotkey: '1', plain: true, onPress: showFirstTab })
```

This shortcut is unavailable when Claude Code runs in the VS Code extension, where buttons have no hotkeys and respond to a click or to Enter.